Step 1 of the dedupe command (`.claude/commands/dedupe.md` in the anthropics/claude-code repository) is an eligibility check. Claude uses an agent to determine whether the GitHub issue (a) is closed, (b) does not need to be deduped, or (c) already has a duplicates comment that Claude made earlier. The examples given for case (b) are broad product feedback without a specific solution and positive feedback. When any of the three conditions holds, the instruction is "do not proceed."